**Q: I assumed `PostToolUseFailure` in Claude Code catches every unsuccessful tool call, but my log is missing a bunch of denied and malformed ones. Bug?**

That's expected behavior. `PostToolUseFailure` only fires for tools that started executing and then failed. Calls rejected before execution never reach it, and there are three kinds: an unknown tool name, input that fails schema or tool-specific validation, and a permission denial.

Validation rejections are returned as `tool_use_error` results before any hooks run, so they fire neither `PreToolUse` nor `PostToolUseFailure`. Permission denials differ: they do fire `PreToolUse`, but not `PostToolUseFailure`. For denials by the auto mode classifier there is a separate `PermissionDenied` event, which doesn't run when you deny a permission dialog yourself, a `PreToolUse` hook blocks the call, or a `deny` rule matches.